**Two ways to meet a dependency for a plugin turned on in claude.ai**

A user can satisfy a marketplace-naming dependency entry, such as one written as `"name@marketplace"`, by installing that dependency from the named marketplace and keeping it enabled. Enabling a same-named claude.ai plugin from their claude.ai account also works. Either one is enough. This pair of options applies to the copy of the dependent plugin that the user switched on for their claude.ai account, which Claude Code loads without a marketplace as `<name>@synced`.